**Choosing whether users can remove an auto-installed plugin**

If users must keep a plugin, mark it `"required"` in `marketplace.json`: Claude Desktop on 3P blocks removing or turning it off, and installs it again for anyone who removed it under an earlier version. If users may opt out, mark it `"auto_install"`, and their removal lasts. With either mark, a new version that you publish reaches devices without editing the configuration or relaunching the app. These rules belong to per-plugin auto-install from a trusted origin, meaning a `url` marketplace served from your inference gateway's or bootstrap server's origin.